**Q: Could someone show me a full curl command for setting which version of our plugin is served?**

Here is a request to the Update Plugin endpoint of the Plugins API, which Claude Enterprise organizations use for organization-owned Plugins:

```bash
curl https://api.anthropic.com/v1/organizations/plugins/$PLUGIN_ID \
    -H 'Content-Type: application/json' \
    -H 'anthropic-version: 2026-10-21' \
    -H "Authorization: Bearer $ANTHROPIC_API_KEY" \
    -d '{
          "served_version_id": "pluginver_01KaZmQpRsTuVwXyZ2b4c6d8"
        }'
```

Set `$PLUGIN_ID` to the Plugin's ID (prefixed `plugin_`), make `$ANTHROPIC_API_KEY` an Admin API key with the `write:plugins` scope, and replace the `pluginver_` value with your version's ID. Running it changes the served version and also pins it, which cannot currently be undone through the API or in claude.ai.